**`agentId` and `ceiling` in `tool.check`**

`tool.check`, the plugin hook event for permission checks in Claude Code, received two additions in version 2.1.290 (October 5, 2026). `agentId` was added to the event so a hook can tell a subagent's permission check from the main session's. `ceiling` was added to the question and the verdict that a mod's `tool.check` hook reads, and it names the approval an organization requires for a tool.